**Can Claude drag one element onto another by giving two element refs?**

It can't. In the Claude API's browser use tool (`browser_toolset_20260801`), `left_click_drag` takes viewport-pixel coordinates only, in both `from` and `target`:

```json
{
  "from": { "type": "coordinate", "x": 120, "y": 300 },
  "target": { "type": "coordinate", "x": 640, "y": 300 }
}
```

The members fall into three groups:

- **Coordinate only:** `left_click_drag`, `scroll`, `mouse_move`, `left_mouse_down`, and `left_mouse_up`.
- **Element reference only** (a tag such as `ref_2` from `read_page` or `find`): `scroll_to`, `form_input`, and `file_upload`. The last is an optional member that should stay disabled unless you need it.
- **Either shape:** `hover`, `left_click`, `right_click`, `middle_click`, `double_click`, and `triple_click`.